**If I pick `claude-opus-5-6` for my Claude Managed Agents agent, do bash and the file tools count as generally available, or does that only hold for older models?**

Neither. Choosing a different model does not change the status, because the agent toolset in Claude Managed Agents is in beta on every model. The agent toolset is the group of built-in tools that Claude can use autonomously within a session: `bash`, `read`, `write`, `edit`, `glob`, `grep`, `web_fetch` and `web_search`. You enable the full set with `agent_toolset_20260401` when you create the agent. Whether that agent runs on `claude-opus-5-6`, `claude-sonnet-4-6` or `claude-haiku-4-5-20251001`, the toolset is a beta feature, and using it requires the beta header `managed-agents-2026-04-01`.